At a concert ticket seller, one specialist agent's instructions forbade refunds above a set amount. While combining it with another agent, Hana moved that limit out of the instructions and into the refund function. Now she needs to show that it still blocks what it should.

Anthropic's single-agent-loop-kit covers this in its step for merging two subagents: "Prove any rule you moved." If a hard limit from either prompt went into a tool, call the tool directly with a case that must be refused, and keep that as a unit test. Hana calls the refund tool herself, without going through the agent, passes an amount over the limit, and confirms the refusal. She then saves that call as a unit test in the project.